A big community and a long support history suggest that the original author of a free and open source (FOSS) project is not directly an adversarial actor, but they do not rule out malware from another submitter. Anthropic advises examining such code directly. Suppliers should be asked outright whether they scan their own code and how they are preparing for AI-accelerated exploit timelines. Before a tool is adopted, its provider's security practices, update mechanisms, past incidents and vulnerability response should be reviewed. The "Zero Trust for AI Agents" guide covers all of this under vendor assessments.